Thinking blocks, the `thinking` content blocks in a Claude Opus 5.6 response, come with a history rule when an application sends them back. In that case the earlier turns of the conversation must be kept unchanged. A Messages API request to `claude-opus-5-6` that returns thinking blocks alongside edited earlier turns can fail with a 400 error. The rule holds regardless of which model the code is migrating from.